**Cross-session message display in Claude Code 2.1.228**

Cross-session messages, which one Claude Code session sends to another, changed in how they appear with version 2.1.228 on August 11, 2026. The sender and the body started displaying inline, where earlier they were shown as a collapsed line. For messages sent to Remote Control sessions on other machines, the sender shown became your Remote Control session name.